**PayPal money that is still on hold at month end**

Funds that PayPal is holding have not been deposited yet and will show up in the following month's settlement. For that reason, the settlements reference in the month-end-prep skill (Anthropic's Small Business plugin) has held transactions listed on their own. It identifies them by status `F`, meaning Funds on Hold. The only statuses it accepts for use are `S` for Success and `P` for Pending, read from the field `transaction_info.transaction_status`.